# Claude Whiteboards: an overview

Claude Whiteboards is a shared board for thinking through ideas with Claude. You contribute by talking, typing, or sketching, and Claude arranges the material into diagrams, flows, and groups, drawing with shapes, arrows, and sections. Each whiteboard is an artifact that you, your team, and Claude work on together, and every one you create is saved in the Artifacts tab.

## When a board fits

A whiteboard suits the stage of work when you don't yet know what the final version should be. Planning a launch, laying out the options for a decision, and running a retro are typical cases. After the structure settles, Claude can convert the board into a doc or a deck when you ask, with a request such as "Turn this board into a project plan."

## Creating one from a conversation

Any chat can produce a whiteboard. Ask Claude for one directly:

- "Start a whiteboard to plan our product launch."
- "Put the options for this decision on a whiteboard, with the trade-offs of each."
- "Map this process on a whiteboard from start to finish."

## Plans, platforms, and usage

The feature is in beta on Pro, Max, Ultra, Team, and Enterprise plans, and it runs on web, Claude Desktop, and Claude Mobile. Team plans have it on by default. Enterprise plans have it off by default until it's turned on in Organization settings > Artifacts. Claude for Teachers doesn't include it yet.

Work in Claude Whiteboards counts toward your plan's usage limits, in the same way as the rest of your work with Claude.